**My Claude Tag API call produced a `ccr_agent_updated` event with `is_virtual` in `updated_fields`. Did I accidentally flip a setting called that?**

No such setting exists. In the Activity Feed, `ccr_agent_updated` records setting changes on a Slack channel or workspace, and `is_virtual` can sit next to the real changes as a marker. It tells you that, before your API request, nobody had stored a setting there or attached a Claude Tag Bundle.

You'll see it in two situations. One is a channel that had no settings at setup, for example when Claude's first use, a person adding Claude, or the API set it up. The other is a workspace where Claude was never used, unless connecting its Enterprise Grid set it up. The Claude Tag API is a beta for Claude Enterprise organizations only.